**Reading the settings in force for an organization**

Knowing the members, roles, and groups of an organization does not reveal which data-privacy, security, or capability settings currently apply to it. The Claude Compliance API answers that question separately from its directory endpoints, one organization at a time, through the effective-settings endpoint. The call needs a Compliance Access Key with the `read:compliance_org_data` scope, and the values that come back are the ones actually in force.